Trial and error has eaten most of a morning for the developer of a veterinary clinic's appointment-reminder writer. Calls to Claude Sonnet 5.6 return a 400 error, and she has been deleting request options one at a time to see which is responsible.

A reference exists for exactly this. "Request requirements", part of the migration guide for Claude Sonnet 5.6 (`claude-sonnet-5-6`), documents the settings that can make the model return a 400 error: https://platform.claude.com/docs/en/models/sonnet-5-6/migration-guide#request-requirements. Three examples are forced tool use (requiring a tool call), prefill (writing the start of Claude's reply) and sampling parameters (values that tune how output is sampled). These three are examples, so she should compare her request against everything listed there. If her code also edits earlier turns while sending thinking blocks back, that can cause a 400 as well and is covered separately under "Preserved thinking".